A developer-experience lead, Carmen, sees that one of her Claude Code numbers is very high and is ready to announce that developers personally approve almost every edit they are offered. Many of her teams, however, have rules that allow edits without a prompt.

The number is "Suggestion accept rate", a usage metric in the Claude Code analytics dashboard at claude.ai/analytics/claude-code for Claude for Teams and Claude for Enterprise plans. It is the percentage of permission decisions for the Edit, Write and NotebookEdit tools that were approvals. Those approvals are not limited to a person saying yes: approvals made by a permission mode, a rule or a hook are included too. Carmen should therefore describe the rate as the share of edit permission decisions that were approved by any of those means, and not as a count of human reviews.